**`VodChannelReigistration` in the Zoom Events API**

`VodChannelReigistration` is the operation ID, spelled exactly that way, for the Zoom Events API call that gets a VOD (video on-demand) channel registration report. It differs from the other six Reports operations because its path starts from a hub and a channel, not from an event. The Events reference in the partner-built Zoom plugin for Claude gives the method as GET.

```
GET /zoom_events/hubs/{hubId}/vod_channels/{channelId}/reports/registrations
```